**What is Lightfield, the one in the Claude marketplace?**

Lightfield is a CRM, short for customer relationship management system, and it has a plugin listing in the Claude marketplace. The listing describes it in one line as a "CRM that remembers everything and works for you." That wording is the listing's own description of the product. Once the plugin is added to Claude, a user can access and manage their Lightfield CRM from inside a Claude conversation, working with records such as accounts, contacts and opportunities through natural language.